**Let Claude access this project from elsewhere** is a General setting in a Claude project's **Project settings**. It controls whether Claude, while working in your other projects, can read this project and manage its threads, the tasks Claude starts from the project conversation. The setting starts off, unless you allowed access in Claude Duet. Projects are in public beta on the Pro, Max, Ultra, Team, and Enterprise plans.